**`claude_desktop_workspace_folders_disabled`**

The Compliance API update type `claude_desktop_workspace_folders_disabled` (`ClaudeDesktopWorkspaceFoldersDisabled`) records that an organization changed the Claude Desktop setting "Allow workspace folders". That setting decides whether members may open folders on their computer in the app. The recorded boolean runs opposite to the setting's label: true means "Allow workspace folders" is off, and false or null means it is on. This entry shows the setting being turned off:

```json
{
  "type": "claude_desktop_workspace_folders_disabled",
  "current_value": true,
  "previous_value": false
}
```